**Q: My advisor event came back with `{"type": "redacted"}` and no text. Bug?**

It is expected behavior. An advisor in Claude Managed Agents (beta, `managed-agents-2026-04-01`) is a stronger model that the primary thread consults during a turn. For an advisor model whose output Anthropic's policy withholds, the event that delivers the advice carries placeholder blocks in place of text:

```json
[{"type": "redacted"}]
```

Opening the advisor's own thread won't get you around this. Each consultation runs as a short-lived platform thread, and under a withholding policy that thread's `agent.message` events are placeholders as well. The working model still received the complete advice, and you can still see the thread's status, timing and usage. Only the wording of the advice is hidden from you.